`subagents` in Claude Managed Agents (beta), when enabled, can take a roster through the optional `predefined_agents` list. Enabled `workflows` accepts the same list. It holds 20 entries at most, and each is a string ID, `{type: "agent", id, version?}` with `version` optional, or `{type: "self"}`.

```json
"multiagent": {
  "type": "multiagent_20261001",
  "subagents": {
    "type": "enabled",
    "predefined_agents": [
      "agent_abc123",
      { "type": "agent", "id": "agent_def456", "version": 4 },
      { "type": "self" }
    ]
  },
  "workflows": { "type": "enabled" }
}
```